Prompt cache TTL (time to live, meaning the cache duration) on the Claude API is consumed while the model generates, not only while the conversation is idle. For that reason the relevant gap is measured start-to-start, from the beginning of one request to the beginning of the next. The choice between the default and the 1-hour duration should rest on the distribution of those gaps. Their average is the wrong statistic for this decision.